# A conversation about missing instructions in a Claude Code transcript

*Two engineers at a Claude Enterprise organization are reading output from the Compliance API's local session messages endpoint, which returns transcripts of sessions run on users' machines.*

**Mira:** The first message says a user typed "[system prompt content not shown]". Nobody typed that.

**Dev:** Look at the whole record.

```json
{
  "type": "compliance_local_session_message",
  "id": "clsm_01J4KpLmNoPqRsTuVwXyZaBa",
  "role": "user",
  "model": null,
  "created_at": "2026-07-09T14:02:11Z",
  "provenance": { "type": "synthetic_marker" },
  "content": [
    { "type": "text", "text": "[system prompt content not shown]", "truncated": true }
  ]
}
```

It has the same fields as every other message, but `provenance` identifies it as a stand-in. The system prompt itself is never returned. You normally get one marker per session, and none if the session has no available content.

**Mira:** Then why can I read our `CLAUDE.md` further down?

**Dev:** Project instruction files appear as ordinary user-role content. Skill content does too, when the client sends it as message content, and nothing distinguishes it from other user text.

**Mira:** What about Claude's thinking, or which MCP servers were configured?

**Dev:** Neither is there. Thinking blocks are never included, and tool definitions and MCP server configuration aren't part of the transcript.

**Mira:** So what am I actually reading?

**Dev:** A reconstruction from the Claude API calls captured during the session: user prompts, assistant text, tool calls, and the text portions of tool results. Apart from size truncation, that content comes back as sent, with no redaction of credentials, URLs, or personal data.

**Mira:** And these user messages holding file contents?

**Dev:** Tool output. An assistant message carries a `tool_use` block, and a user message carries the `tool_result` whose `tool_use_id` points back to it.